**We've shipped on the Claude API for a while and are now looking at adaptive thinking. Can we inspect the reasoning, and can we tell how many tokens it consumes?**

Yes to both. With adaptive thinking on Claude Platform, you work with thinking blocks, the blocks that hold Claude's reasoning. You can read that reasoning, and you can stream it as well. You can also count the tokens that the reasoning takes. Anthropic's cookbook has an example named "Work with thinking blocks" that covers all of these together: using adaptive thinking, reading Claude's reasoning, streaming it, and counting its tokens.